# Questions about running several Claude Code sessions and agents (2.1.323)

These answers cover Claude Code version 2.1.323, dated November 12, 2026.

**How many messages can my sessions send each other on their own?**
The release lifted the allowance from about 20 to 100,000 for each of your sessions on the same machine. That number counts messages a session can send the others without a prompt from you. A session in the Code tab of Claude Desktop received a matching change: it had been able to send 20 messages to your other sessions before waiting for you to type again, and the figure became 100,000.

**Does `claude rm` destroy my conversation?**
No. The command and the agents view were reworded to say that a session is removed from the list, where they had said deleted. The help for `claude rm` states that the conversation is kept and that `claude --resume` lists it.

**Why is a split-pane teammate being refused?**
Agent teammates in split panes were changed to check that requests come from their team lead. If a teammate outlives its lead, its asks are refused. Plan approvals are also affected: after `/clear` or `/resume`, they have to be sent again.

**My subagent rows lost their custom look. Can I restore it?**
The `subagentStatusLine` setting was removed in this version, and subagent rows always use the default look. A settings file that still contains the key loads as before, so leaving it in place causes no loading problem.